A startup founder paying for event streaming hears that one person and an AI agent rebuilt such a system within days, and he wonders whether the story is complete. It concerns Helix, Datadog's Kafka-comparable streaming service. Claude Code did most of the construction, with one human steering it.

Sesh Nalla, Datadog's VP of engineering, said: "To our disbelief, in a few days we had a fully functional Kafka comparable system." When the team started shadowing it, he said, they saw opportunities where it could be 2x to 5x cheaper. He described these savings as opportunities.

The part the founder had missed is production. Operational hardening was earned only over time and by more than one person. As of the July 21, 2026 claude.com article, Helix was still in the process of rolling out.